**Decision Guide: Which Blinding Situation Does Your Trial Face?**

Blinding is not the same in every study, and Section 6.3 of the NIH-FDA clinical trial protocol template, an asset of the clinical-trial-protocol skill in Anthropic's anthropics/healthcare repository, asks for different text in different situations.

**Blinding is attempted but known to be imperfect.** The study intervention or the control product may produce obvious effects in some participants, among them fever, bradycardia, dry mouth, injection site reactions or shifts in laboratory data. Identify these actual or potential problems. If plans exist to gauge or manage them, describe those plans. One example is having endpoints measured by study staff who cannot see information that might reveal a participant's group.

**Some investigators stay unblinded.** A design may allow this so that they can adjust medication, for example. The protocol should then explain the means of shielding the remaining investigators.

**Blinding is judged unnecessary for some or all observations.** Explain why. The template offers two illustrations: a random-zero sphygmomanometer eliminates possible observer bias in reading blood pressure, and Holter tapes are often read by automated systems that are presumably immune to observer bias.

**Blinding is desirable but not feasible.** Discuss the reasons and the implications.

Beyond these branches, the template asks for a description of efforts to keep the intervention and control/placebo as indistinguishable as possible, of measures against unblinding by laboratory measurements if such measures are used, and of plans to manage and report inadvertent unblinding.

The skill's README cautions that its protocols are preliminary and do not constitute official FDA or IRB determination or approval.